A freelance illustrator who also maintains her own portfolio site has heard about an AI tool that can fix bugs and write code, and she wonders whether the subscription she already pays for lets her use it or whether she needs a separate account. The tool is Anthropic's Claude Code, and it can be reached in several ways. It is available with a Claude Pro, Max, or Ultra plan, with a Team or Enterprise plan, or with a Claude Console account. The steps are short: she downloads Claude Code and signs in. If her access comes from a Claude plan, she uses her Claude credentials; if it comes from a Console account, she uses her Console credentials.